Outlook app and browser details appear on usage events from Claude for M365, Anthropic's Office add-ins. In Outlook, most events name which Outlook app is in use. Events about one of the add-in's databases carry the browser's family, such as Edge, and its major version. These are sent when a database is created, opens slowly, opens without its tables, or refuses to open, or when a page stops using one until it reloads. The event for a failed operation on saved chat history, such as a read, save, or delete, carries the browser's family. These events keep nothing else of the user agent.